**Got the deny reason from the Claude Console history page for my failed AKS exchange. What do I compare next?**

Decode the token that Microsoft Entra issued to the pod and hold it against your Anthropic federation issuer and rule. Four Azure-side causes are the most common:

- **Issuer:** `iss` must be identical to the registered `issuer_url`, which is `https://login.microsoftonline.com/<TENANT_ID>/v2.0` for v2.0 tokens.
- **Lifetime:** `exp` minus `iat` must not exceed the issuer's `max_jwt_lifetime_seconds`.
- **Audience:** `aud` must equal the rule's `audience` exactly. In v2.0 tokens this is the audience app registration's client ID.
- **Claim names:** Every claim the rule matches must exist in the token. A v1.0 token carries `appid`, not `azp`.

If `ver` is `1.0`, the expected issuer and audience values differ too.